**Opening Claude Code's rewind menu from the keyboard**

There is a way to reach the rewind menu in Claude Code without typing `/rewind`, and it depends on the state of the prompt input. With nothing typed, it opens the menu. With a draft typed and vim mode off, it wipes the draft instead, though the draft is saved to input history and `Up` recalls it. Users of vim mode start from NORMAL mode. The shortcut is two presses of the `Esc` key.